A request to the Claude API can be at fault in its shape or in its size. When the format or the parameters are invalid, the API replies with 400 `invalid_request_error`. When the request goes over the size limits, the reply is 413 `request_too_large`. Sending the identical request a second time is pointless in both cases, because the Claude API classes these two errors as not retryable.